Searching Claude's response for some "saved" flag, the developer of a piano-practice journal finds nothing. The plan had been to write a student's messages to the database only when the server failed to keep them.

That plan can't work with message threads, the beta Messages API feature (header `message-threads-2026-08-12`) that keeps a conversation on the server for a short time. Neither a create response nor a continue response reports whether the API stored the turn. The app learns of a failure one step later, when the next continue request returns a 404 error with the code `thread_not_found`.

The journal therefore remains the source of truth. It records every student message and every Claude reply as they happen, and it includes a replay path from its first version: resend the full conversation with `system` and `tools` in a new create request, then continue from the new response `id`.